Prompt caching gives no discount the first time a piece of context is sent to the Claude API. That opening request is billed at full cost, whether or not `cache_control` is set. Savings appear on subsequent requests that reuse the cached context, and they apply to the cached portion. The TypeScript SDK call below costs less only from its second run onward.

```typescript
const response = await client.messages.create({
  model: "claude-opus-5-6",
  max_tokens: 16000,
  cache_control: { type: "ephemeral" },
  system: largeDocumentText,
  messages: [{ role: "user", content: "Summarize the key points" }],
});
// First request: full cost
```